**A freshly provisioned MCP tunnel**

A freshly provisioned MCP tunnel in the Claude Console has a name, a `tnl_...` ID and an assigned domain, but it carries no traffic. MCP tunnels, in research preview on Claude Platform, route traffic to MCP servers in your private network, and that route opens only after two further events. The tunnel stack, which is the software you run inside your network with Helm or Docker Compose, has to dial in using the tunnel token. A CA certificate also has to be registered on the tunnel. One event without the other is not enough.